**We route Claude Code cloud sessions to a self-hosted environment. Can we bake policy into the runner image, and will admin-console policy still arrive if we use Bedrock?**

Yes to the first part. Cloud sessions routed to a self-hosted environment also read the managed settings file in the runner image, in addition to the server-managed settings that cloud sessions normally receive. That file doesn't apply unconditionally, though: Claude Code's rules for combining managed sources decide when it takes effect.

On the second part, no. Self-hosted sessions on Amazon Bedrock or Google Cloud's Agent Platform don't receive server-managed settings, which are the ones pushed remotely through the admin console. Don't count on a key set only in the console to govern those sessions.